**Announcement to all staff: some Claude Tag controls will start refusing manual changes**

On Monday one of our organization owners will turn on Claude Tag read-only mode. It is a setting for the whole organization, and it covers changes made by hand in both claude.ai and Slack. Afterward, the platform team's scripts will keep managing Claude's settings through the Claude Tag API, a beta for Claude Enterprise organizations such as ours.

**What will be refused.** Apart from the exceptions in the Claude Tag read-only mode rules, you will no longer be able to do these things by hand:

1. Turn Claude on or off.
2. Change other setting values, such as Claude's instructions or the model.
3. Attach or detach a Claude Tag Bundle. Bundles give Claude access to things such as repositories.
4. Set up or remove a channel in claude.ai's administrative settings.
5. Disconnect a Slack workspace in claude.ai.

**Asking an owner to do it for you won't work.** Owners get the same refusal as everyone else for these kinds of change. What an owner can do is switch the mode off in claude.ai, and we want that to be rare. Please send requests to the platform team instead.

**What still works, and what we ask of you.** The mode allows some Bundle changes. Editing what a Bundle holds is one of them, which means a person can still widen what Claude can reach even though attaching a Bundle is refused. If you maintain a Bundle, tell the platform team before you edit its contents.